Last on a decommissioning checklist at a bike-share operator is the line "cut off outside access to the old bucket." The support bot, built on the Claude API, stopped using that bucket long ago, and every object in it is past the retention period. An engineer is ready to strip Anthropic's permissions.

One step comes earlier. The bucket was customer-owned storage for Enterprise Frontier Safeguards (EFS), the beta in which Anthropic writes encrypted safety data to a bucket that you own. After you stop using such a bucket, delete its storage destination if you can.

If the destination can't be deleted, the engineer leaves the permissions in place and talks to the company's Anthropic account team before removing Anthropic's access. The age of the contents is no exception: this applies even once everything in the bucket is past the retention period.